**Reading, changing or removing one session resource in Go (beta)**

Working on one resource of a beta session means sending GET, POST or DELETE to /v1/sessions/{session_id}/resources/{resource_id}. A Go caller passes the context, the resource's ID and a params struct; no `sessionID` argument appears in the signatures. Reading and changing each produce their own union response type, while removal produces `*anthropic.BetaManagedAgentsDeleteSessionResource`. The Anthropic Go SDK names the three operations `Get`, `Update` and `Delete` on `client.Beta.Sessions.Resources`.

```go
client.Beta.Sessions.Resources.Get(ctx context.Context, resourceID string, params anthropic.BetaSessionResourceGetParams) (*anthropic.BetaSessionResourceGetResponseUnion, error)
client.Beta.Sessions.Resources.Update(ctx context.Context, resourceID string, params anthropic.BetaSessionResourceUpdateParams) (*anthropic.BetaSessionResourceUpdateResponseUnion, error)
client.Beta.Sessions.Resources.Delete(ctx context.Context, resourceID string, params anthropic.BetaSessionResourceDeleteParams) (*anthropic.BetaManagedAgentsDeleteSessionResource, error)
```